When a ski resort closes for the summer, its developer runs a teardown script. This year he wants the script to also erase the winter package of tools that Claude used in Slack, and he is searching for the call that does it.

That package is a Claude Tag Bundle, a named set of access such as repositories and credentials, and deleting it is not a job for the script. Organization owners and Claude Tag admins can delete a Bundle only in claude.ai. The same people can create a Bundle in claude.ai when the next season's set is needed.

What the script can do, through the Claude Tag API (in beta, for Claude Enterprise organizations only), is detach the Bundle from channels or workspaces and change parts of it. The developer automates the detaching and asks an owner or Claude Tag admin to delete the Bundle itself.